A product designer whose studio is on the Claude Team plan wants a copy of her own chats. A friend with a personal account told her where to click, but under Settings > Privacy she sees no "Export data" button.

On Claude Team and Enterprise plans, a member's ability to export depends on an organization setting named "Allow members to export their own data". An organization Owner or Primary Owner has to turn it on first. Her next move is to ask an owner whether that setting is on.

After it is enabled, she follows the same steps as an individual user: open Settings > Privacy on the Claude web app or Claude Desktop, click "Export data", and wait for the download link to come by email.